**Claude vision in healthcare and high-stakes tasks**

Claude vision, on any model including Claude Opus 5.6, can analyze general medical images. It is not designed to interpret complex diagnostic scans such as CTs or MRIs, and its outputs are not a substitute for professional medical advice or diagnosis. More broadly, Claude's image interpretations should always be carefully reviewed and verified, especially in high-stakes use cases. Tasks that require perfect precision or sensitive image analysis should not run on Claude without human oversight.